**We're on Claude Enterprise, so project breakdowns in the cost analytics API should just work, right? I only want to filter by a tag, not group.**

Being on Claude Enterprise isn't enough by itself. In the beta Usage and Cost Analytics API, `claude_project_id` and project tags require a Claude Enterprise organization that also has access to project tags. The rule covers filtering as well as grouping, so a tag filter returns a `400` error without that access, as it does for a Claude Console organization.

Separate rules apply if you call with a parent organization's key. The project tag rules also govern requests that include chat and session tags.